**After upgrading, my Claude agent makes more tool calls and writes more. Why?**

*Same prompt, newer model, no better accuracy. I'm puzzled.*

Look for instructions someone added to compensate for an older model. The common ones are over-specific: "verify twice," "be maximally thorough," a mandatory step-by-step procedure, or a hand-rolled reasoning scratchpad (a prompt-defined space where the model is told to write out its reasoning). A newer Claude model follows such text to the letter, which yields extra tool rounds and extra writing that you pay for with no accuracy gain. Anthropic measured this on a support-desk evaluation: prompts written for Claude Opus 4.8 cost more per ticket on Claude Opus 5 at unchanged accuracy. Running `/claude-api prompt-audit` in Claude Code reports text written for a different model.